The outreach-composer skill in Anthropic's Small Business plugin tells Claude what to do after the owner edits an outreach sequence: fold every correction into the shared voice profile file, `../../../shared/voice-profile.md`, then confirm in one line. Its example confirmation is:

```
Updated. Cut "just following up" from message 2 and noted it in your voice
profile so it won't come back.
```

According to the skill, that last clause is what makes it feel like it is learning rather than being re-corrected every week.